An open-source mapping nonprofit wants Claude in Slack to clone a new tile-server project. A volunteer proposes adding GitHub's hosts to the list of permitted sites and expects that to unlock the clone.

That list, a Bundle's domain entries in Claude Tag, isn't the control for this traffic. Domain entries apply only to requests that go through Agent Proxy, and in an environment that Anthropic hosts they neither allow nor block API requests or Git operations on GitHub. An allow entry won't grant the clone, and a block entry wouldn't prevent a push either.

The deciding setting is the set of repositories that Claude can use. The nonprofit should make the tile-server repository one of them, and manage that set whenever it wants to narrow GitHub access. The Claude Tag API is a beta limited to Claude Enterprise organizations.